Signed requests and configurable failure handling are two traits Anthropic gives for the arrangement in which Claude is pointed at an organization's AI security server and governed prompts wait for that server to allow or deny them. In the announcement's words, "Requests are signed, failure handling is configurable". The feature described is inference hooks, in beta for Enterprise organizations as of August 5, 2026.